**Summary only, or summary plus the latest exchange?**

*Q: When my Claude message thread compacted, I had just sent some `tool_result` blocks. Are those lost? And can the new thread still see the customer's last couple of messages exactly as written?*

They aren't lost. With threshold compaction (beta) on a thread, the summary in the `compaction` block covers the entire conversation, including the new messages of the request that reached the trigger, so those `tool_result` blocks don't need to be sent again. If you want recent turns preserved verbatim, put them in the new thread's create request after the `assistant` message that holds the block, and finish with a `user` message. On models with preserved thinking, strip the `thinking` and `redacted_thinking` blocks from the turns you add.